**When an escalation should come back down**

An escalation is the handoff of a support issue to another group, such as engineering, product or leadership, because normal support cannot carry it further. Anthropic's customer-support plugin, published in the GitHub repository anthropics/knowledge-work-plugins, includes a skill called customer-escalation that packages these handoffs. The skill also addresses the reverse movement, de-escalation, on the premise that "not every escalation stays escalated."

Four conditions justify de-escalating. The first is that the root cause has been found and turns out to be something support can resolve. The second is that a workaround has been found that unblocks the customer. The third is that the issue resolves itself. The fourth is that new information changes the severity assessment.

The third condition comes with a qualification. An issue that clears up without intervention may be de-escalated, but the skill still wants its root cause documented.

Once the decision is made, the skill calls for four actions. The support agent notifies the team that received the escalation, updates the ticket with the resolution, informs the customer of the resolution, and documents what was learned for future reference.

Documentation shows up in both the self-resolution condition and the final action, and it matches one of the skill's general best practices, which is to document everything. The reason given for that practice is that the escalation trail is valuable for pattern detection and for process improvement.